**How can I see what the `ant` CLI actually sends to the Claude API?**

*One of my commands returns something I don't expect, and I'd like to look at the raw traffic. Is there a verbose mode?*

Use the `--debug` flag. `ant`, the command-line tool for the Claude API, then prints the exact HTTP request it made and the exact response it got back for that command. Both sides include the headers and the body, so you can check the payload the CLI built from your flags as well as what the API returned.

```bash
ant --debug models list
```

API keys are redacted in this output, and it is written to stderr.